Whenever a request dies, the test script for a houseplant-care advice app on the Claude API writes a placeholder row with a score of zero into `results.jsonl`. The developer added this so that every test question would have a line in the file.

For an eval, that placeholder does three kinds of harm. It occupies the `(case, rep)` slot, the position reserved for one repetition of one test case. It blocks resume, because the slot appears filled when an interrupted run is picked up again. It also scores an infrastructure problem as a model failure, although no advice about ferns or succulents was ever produced to judge.

The fix is to keep such attempts out of `results.jsonl` altogether. An attempt with no scorable output goes to the `errors.jsonl` sidecar, along with its failure class: harness/serving error, timeout, or served-model mismatch.